A platform engineer at a furniture retailer already runs everything on Amazon's cloud and wants a model that turns product text into vectors there too. She asks whether the embedding provider that Anthropic prefers can be obtained through AWS.

The answer is in the Claude Cookbooks embeddings guide, `third_party/VoyageAI/how_to_create_embeddings.md` in the anthropics/claude-cookbooks repository. Anthropic offers no embedding model of its own and has partnered with Voyage AI as its preferred provider of text embeddings, which are numerical vectors representing strings. According to the guide, Voyage embeddings are available on AWS Marketplace, and access takes two steps in order. She first subscribes to the model package, which ends with an ARN identifying the package for her chosen region. She then deploys the model package, for which the guide recommends a provided notebook run in SageMaker Studio. This route sits alongside the `voyageai` Python package and Voyage's HTTP API.